`installed_plugins.json` and the plugin cache, both under `~/.claude/plugins/`, are what Claude Code reads to load plugins when a session starts. This startup load doesn't use the network. The marketplaces declared in settings are checked later: once the session has started, Claude Code looks at them in the background, which is when it can clone a missing marketplace or re-fetch one whose source changed.